A freelance developer named Idris saw a colleague's screen with a map of a legacy system drawn next to the chat. He installed the same plugin, ran its commands and got no such display. He wonders whether his install is broken and whether his earlier results are worse for it.

Neither is the case. The live progress pane of the code-modernization plugin is built on Claude Code's function hooks, an early-access feature that is off by default. Idris turns the hooks on by setting a flag when he launches Claude Code:

```sh
CLAUDE_CODE_ENABLE_FUNCTION_HOOKS=1 claude
```

His earlier work is unaffected. When the flag is absent, the pane never loads, and the plugin's commands, agents and workflows behave the same as they do with it.